The Instrument Data to Allotrope skill for Claude converts raw laboratory instrument files to Allotrope Simple Model (ASM) JSON or flattened 2D CSVs, but users are not bound to the Allotrope standard. They can customize the skill so that it uses their own specific data schemas or their own file output formats in place of Allotrope.